A request full of images that fits on the Claude API may be too large on Claude Models on Google Cloud (Google managed), where the request size limit is smaller. Code moved there must also embed every image as base64 data, the only source type accepted. Within those bounds, the Messages API on the Google managed offering gives every Claude model vision.